A university student on a club golf team cannot tell why her scores have stalled. She practices a little of everything and has no idea which part of her play deserves the hours. She asks what a professional coach would add that she cannot work out alone.

The listing for PGA – Play Golf, an app in the Claude marketplace, offers an answer in its description of a PGA of America Golf Professional. According to the listing, the professional's "expertise and on-course insight helps you understand your game more clearly and improve where it matters most." The listing thus names two benefits: a clearer understanding of one's own game, and improvement in the areas that count most. The student can add the app to Claude, compare coach offerings, view availability and book a lesson.